**The `Bearer ` prefix in a stored Agent Proxy token**

`Bearer `, including its trailing space, belongs inside the stored value of a bearer-token secret reference on Claude Code's self-hosted Agent Proxy. A secret reference keeps the credential's value on the proxy's side, and for a bearer token that value is the whole header value, not just the token. Commands that store it therefore write the prefix first:

```bash
printf 'Bearer %s' "$TOKEN"
```

The same `printf` is used when writing a file on a Linux VM and when creating a Secret in Kubernetes.